# Troubleshooting: an async prompt generator fails in the Agent SDK

With streaming input, your code passes `query()` an async generator that produces the messages. When that generator fails, the TypeScript and Python Agent SDKs report it differently.

## TypeScript

**Symptom:** the `for await` loop over `query()` throws an `AbortError` reading `Operation aborted` or `Claude Code process aborted by user`.

**Causes:** either message means the query was aborted. Your generator may have thrown, or your code may have called `abort()` on the `AbortController` supplied in the `abortController` option. If no abort was intended, look for where `abort()` is called.

**Diagnosis:** the `AbortError` omits the generator's own error message, so catch, log and rethrow inside the generator. `loadMessages` stands for your own code.

```typescript
async function* prompts() {
  try {
    yield* loadMessages();
  } catch (err) {
    console.error(err);
    throw err;
  }
}
```

## Python

**Symptom:** the `async for` loop over `query()` simply ends, with no exception, before all your messages are answered.

**Evidence:** the SDK logs this line at `ERROR` level, and Python prints it to stderr when logging has not been configured:

```text
Prompt stream failed; closing stdin: <your exception's message>
```

**Diagnosis:** to get the traceback, wrap the generator's body, log the exception with its traceback, and raise it again. `load_messages` is again your own code.

```python
async def prompts():
    try:
        async for message in load_messages():
            yield message
    except Exception:
        logging.exception("prompt generator failed")
        raise
```

In both languages, the logged error is the one to fix.